**Under what conditions does a request error actually terminate the sample Python async tool loop?**

There are two. This loop for async tools on the Claude Messages API, which runs slow tools in the background and sends their results later, uses `anthropic.Anthropic(max_retries=10)`. It ends when the last of those 10 retries fails. It also ends when the SDK doesn't retry the error at all, in which case the retry setting gives no protection.

The outcome is identical in both cases. The loop's `finally` block stops the work of each running call and ends that call with a `failed` result in `messages`. It also adds any final results that the loop hadn't sent. A test run or build in progress at that moment doesn't get to finish.